`base44-remote-dev` is one of the skills included in the Base44 plugin in the Claude plugin marketplace. It is for developing a Base44 app remotely from one's own coding agent by connecting that agent to the Base44 sandbox. The listing names Claude Code, claude.ai, or any MCP (Model Context Protocol) client as the agent, and it states that cloud agents connect over MCP.